**Briefing: Usage Analytics in the La Growth Machine Extension for Claude**

*Background.* La Growth Machine (LGM) is a platform for multichannel sales outreach. Through an extension listed in the Claude marketplace, it can be connected to Claude for managing campaigns, leads, audiences and conversations. The listing says that getting started takes no code: install the extension, supply a La Growth Machine API key, and ask Claude about outreach.

*What is sent.* According to the listing, every tool call produces one first-party analytics event. That event holds two items only, the event name and the tool name. Conversation content is excluded, and so is lead or message data.

*Where it goes.* The destination is La Growth Machine's own API:

```
https://apiv2.lagrowthmachine.com/flow/tracking/mcp
```

*How it is authenticated.* The analytics request uses the very API key that the user provides, the one entered at setup.

*How to stop it.* Analytics are opt-out, which means that they are sent unless the user turns them off. The listing gives two ways to do so. The first is to enable the toggle labeled "Disable usage analytics". The second is this setting:

```
LGM_DISABLE_TELEMETRY=true
```

Either route stops all analytics requests. For further detail, the listing directs readers to the extension's README and privacy policy.